**Skills and connectors in the Claude in Chrome side panel**

The Claude in Chrome side panel, now a Claude Cowork session, brings the user's skills and connectors into the browser. Anthropic's announcement says that they "come along into the browser," so conversations held in the panel can use them. The same announcement states that these conversations are saved to history and can continue in the Claude apps.